**Q: When I take a calling plan off a Zoom Phone common area, the path identifies the plan by its type. Have I got that right?**

Yes. The Phone API reference in the partner-built Zoom plugin, part of Anthropic's knowledge-work-plugins repository, ends the unassign path with a `{type}` parameter:

```
POST   /phone/common_areas/{commonAreaId}/calling_plans
DELETE /phone/common_areas/{commonAreaId}/calling_plans/{type}
```

Assigning calling plans to the common area is the POST call, whose operation ID is `assignCallingPlansToCommonArea`. Unassigning a calling plan from it is the DELETE call, whose operation ID is `unassignCallingPlansFromCommonArea`. Both paths take the common area's ID as `{commonAreaId}`, and only the DELETE path adds the plan type.